**Q: When my Managed Agents session idles with requires_action, I've been assuming it wants an answer to the last tool call I saw. Is that safe?**

Don't guess from arrival order. In Claude Managed Agents, an idle event with `stop_reason.type == "requires_action"` carries `stop_reason.event_ids`, the list of custom-tool-use events that are waiting for an answer. The Claude Cookbook's MongoDB Atlas fraud-review agent, written in Python, stores every `agent.custom_tool_use` event in a `pending` dict keyed by `ev.id`, then looks up each listed ID to recover the tool's name and input:

```python
pending = {}
for ev in stream:
    if ev.type == "agent.custom_tool_use":
        pending[ev.id] = ev
    elif ev.type == "session.status_idle":
        stop = getattr(ev, "stop_reason", None)
        if stop is not None and stop.type == "requires_action":
            for event_id in stop.event_ids or []:
                call = pending.get(event_id)
```

`stream` is the session's open event stream.